Building a settings panel for a climate-modeling workbench, a developer looks for an on/off switch for reasoning on Claude Fable 5.2, so that researchers can choose between speed and depth.

Claude Fable 5.2, a model for demanding reasoning and long-horizon agentic work, has adaptive thinking always on. The panel should expose effort, which is the main control for thinking depth, latency and cost on this model. All five levels are supported: `low`, `medium`, `high`, `xhigh` and `max`. The API default is `high`, so that is what a request gets when no level is given. In the Messages API the chosen value goes in `output_config.effort`.

If the workbench later adds Claude Mythos 5.2, the guidance text can be reused, because the effort recommendations for Claude Fable 5.2 apply to Claude Mythos 5.2 too.